SCIM provisioning for Claude is configured in the Claude application in Microsoft Entra ID. It is limited to Enterprise plans and eligible Console organizations and needs an Entra ID P1 or P2 license.

1. Go to **Provisioning → Get Started**.
2. Set **Provisioning Mode** to **Automatic**.
3. Enter the **Tenant URL** and **Secret Token** from the WorkOS setup flow in Claude's Identity and access settings.
4. Click **Test Connection**.
5. Under **Mappings**, confirm that the email attribute matches the single sign-on (SSO) email claim, typically `user.mail`.
6. Set **Provisioning Status** to **On** and save.